**`httpx2.alias_httpx()`**

`httpx2.alias_httpx()` is the alternative to editing `httpx` imports when an application moves to the `anthropic` Python SDK 1.x, whose HTTP layer is `httpx2`. Call it at the top of the application's entry point. The alias also covers tools that work by patching `httpx`, including the mocking and recording libraries `respx`, `pytest-httpx` and `vcrpy`, and instrumentation from OpenTelemetry and Sentry. Whether to rewrite imports or use the alias is a decision for the project owner.

```python
# top of the application entry point
import httpx2

httpx2.alias_httpx()
```